# Troubleshooting: a Claude Code subagent hook fires too little or too often

The `SubagentStart` and `SubagentStop` hooks in Claude Code filter events by agent type name, using the hook's matcher. These symptoms point to matcher or scope problems.

**The hook never runs for a custom subagent.** Check whether the matcher uses the filename. For custom subagents the agent type is the `name` field in the agent's frontmatter. Built-in agents match by agent name, such as `general-purpose`, `Explore` or `Plan`.

**The hook misses a subagent shipped by a plugin.** The agent type here is the plugin-scoped identifier, such as `my-plugin:reviewer`, and not the bare frontmatter name. The colon causes the matcher to be treated as a regular expression, so write `^my-plugin:reviewer$` to match exactly.

**The hook is silent for the built-in `web-fetch` subagent.** For this subagent, Claude Code runs `SubagentStart` and `SubagentStop` hooks from managed settings only. If your hook lives anywhere else, match `WebFetch` in `PreToolUse` as the replacement for `SubagentStart`, or in `PostToolUse` as the replacement for `SubagentStop`.

**`SubagentStop` fires for agents you don't recognize.** Claude Code uses internal agents for some of its own features, such as prompt suggestions and `/btw` side questions, and the event fires when they finish. Their `agent_type` is the agent name the session itself runs as, such as one set with `--agent` or the `agent` setting. A session running without one produces an empty string.

**Events with an empty `agent_type` keep arriving.** A hook receives them when its matcher is omitted, is `""` or `"*"`, or is a regular expression that matches an empty string. Switch to a matcher that names agent types, because such a matcher doesn't match an empty `agent_type`.